**Debate feedback that skims the surface**

A practice app for high school debaters sends speeches to `claude-sonnet-5-6` on the Claude API with thinking in use. Thinking is the work Claude does before it answers. The critiques catch weak phrasing but miss circular arguments, and the developer's first impulse is to paste "think step by step" at the top of the prompt.

That line is best left out from the start, because thinking already does that work. Shallow answers have an order of remedies:

1. Raise effort. Effort sets how many tokens Claude spends on the whole response, including how often and how deeply it thinks.
2. Steer thinking from the prompt, once effort has been raised.

For the debate app, the developer increases effort and reruns the same sample speeches. Prompt changes come afterward, if circular arguments still slip through.